# Design note: blocking Claude Code's Code Mode across an organization

**Goal.** Prevent all users from running Code Mode, the experimental Claude Code feature in which Claude writes JavaScript that makes tool calls.

**Mechanism.** Managed settings, the policy that administrators deploy, carry the variable with the value `0`:

```json
{
  "env": {
    "CLAUDE_CODE_EXPERIMENTAL_CODE_MODE": "0"
  }
}
```

The reverse isn't available: managed settings can't turn Code Mode on for users.

**Placement when a policy exists.** An organization that already deploys a policy through MDM or a managed settings file adds the variable to that policy's `env` block. It also adds the variable to any server-managed settings that already deliver a policy. Creating a new higher-ranked source for it, such as server-managed settings that weren't in use before, has a side effect: by default, Claude Code then ignores the existing policy's permission rules and most of its other settings.

**Placement with a policy helper.** An MDM policy or managed settings file may set a policy helper, which outputs `managedSettings` objects. In that case the variable also goes into the `env` block of every `managedSettings` object that the helper already outputs.

**Placement when cloud providers are reachable.** Server-managed settings alone leave a gap. Someone who sets a provider variable such as `CLAUDE_CODE_USE_BEDROCK` in their shell or user settings can start Code Mode without ever receiving server-managed settings. Where users can connect through a cloud provider, the `0` belongs in MDM or a managed settings file.